**Keeping a connector's app in view while talking to Claude**

Someone in a third-party deployment of Claude Desktop who works with a connector's interactive app can have it stay open beside the conversation. This works in two places, Chat and Cowork. The feature is a side panel, which arrived for third-party deployments with v6.6395.0 on 2026-11-17.